**Three ways to deliver Claude Code plugins without a git-host account**

Account-free entry sources, a pre-populated plugins directory and claude.ai organization settings each bring a company's Claude Code plugins to users who have no git-host account.

- **Entry sources that need no git account**: marketplace entries such as an `archive` zip downloaded over HTTPS or a public git repository.
- **A pre-populated plugins directory**: the approach used to seed containers and CI.
- **claude.ai organization settings**: distribution on a Team or Enterprise plan, where users' git credentials aren't involved.